**Incident review: a coding agent's context gauge read too low on Claude Sonnet 4.6**

**What happened.** A coding agent on the Claude API, using thinking and prompt caching, had its output cut off at the context window limit while the team's dashboard showed plenty of room.

**Cause 1: one input field out of three.** The gauge read the `usage` field, which every response provides, but took only `input_tokens`. Prompt caching splits input across three fields, and each counts toward the window. The corrected Python helper adds them:

```python
def input_in_window(usage: dict) -> int:
    return (
        usage["input_tokens"]
        + usage["cache_read_input_tokens"]
        + usage["cache_creation_input_tokens"]
    )
```

**Cause 2: thinking was left out of the output allowance.** The team reserved space for visible text only. Thinking tokens count toward the context window limit and are a subset of `max_tokens`. They are also billed as output tokens and count toward rate limits.

**Cause 3: a wrong assumption about earlier turns.** The forecast assumed that thinking blocks from previous assistant turns disappear. On Claude Sonnet 4.6 the API keeps them by default, and they count like any other input tokens. The same default holds for later Sonnet models, Claude Opus 4.5 and later Opus models, Claude Haiku 5.5, Claude Fable 5, Fable 5.1 and Fable 5.2, and Claude Mythos 5, Mythos 5.1, Mythos 5.2 and Mythos Preview.

**Actions.** The gauge now sums all three input fields and allows for thinking within the output. Unusually large requests are estimated with the token counting API before they are sent. The team also adopted server-side compaction, the primary context management strategy for agentic workflows that near the limit.